Subscribers to a newsletter-digest service have only ever toggled topics on and off. The next release adds a "tell us how you like it written" field and lets readers paste article links for Claude to include. The developer views both as minor interface work.

On Claude Platform, each is a reason to classify the offering again as promptable (end customers give open-ended instructions and get open-ended output) or non-promptable (the product reliably limits one or both). Do it before making the change. The triggers on the input side are adding a chat box, a custom instructions field, or an API, and accepting a new kind of content, such as links or file uploads. The classification sets which end customers (your own customers) you can serve with Enterprise Frontier Safeguards (EFS) or, on certain models, zero data retention (ZDR).